White blood cell count in cancer chemotherapy is an example of a stipulated indicator whose toxic or untoward change could trigger a dose change; failure to respond is another such trigger. A protocol should spell out these conditions if applicable, and it must explicitly name the dose-limiting effects it anticipates. Both instructions come from Section 6.1.2, Dosing and Administration, of the FDA Clinical Protocol Template bundled with the clinical-trial-protocol skill in anthropics/healthcare.